**List Plugins rate limit**

List Plugins (`GET /v1/organizations/plugins`) in the Claude API has a rate limit of 300 requests per minute. The limit applies to the organization the key was created in, or to the parent organization if the key has no organization of its own. It is not reserved for this one endpoint: all Plugins API `GET` requests and validation requests share it. The Plugins API is for Claude Enterprise organizations only, excluding organizations with HIPAA readiness enabled.